# Decision guide: the Long-Horizon Coding Agent Demo has gone quiet

Several problems in Anthropic's archived Long-Horizon Coding Agent Demo, the re:Invent 2025 agent that runs on AWS Bedrock AgentCore, produce silence instead of an error. The questions below are drawn from the gotchas in its onboarding guide.

**Are there no commits, and have fewer than 30 minutes passed?** Wait. The agent assembles a large batch of files first and takes 20-30 minutes to make its first commit. Once commits exist, a post-commit hook and a background push loop push them. After 30+ minutes with no commits, check CloudWatch logs for errors.

**Do the logs stop right after the initial handler init?** Suspect the IAM role. The execution role is `claude-code-agentcore-role`, and a CDK deploy with the wrong `agentCoreRoleName` gives the policies to the auto-created `AmazonBedrockAgentCoreSDKRuntime-*` role. Lacking access to Secrets Manager, SSM and CloudWatch, the container starts and then crashes silently. Always deploy with `make deploy-infra`, which supplies the correct defaults.

**Did the image push cleanly but never start?** Check its architecture. AgentCore uses AWS Graviton, where an x86_64 image fails silently. Rebuild with `docker build --platform linux/arm64 -t <ECR_URI>:latest .`

**Is only your own debug output missing?** Look for `print()` in `bedrock_entrypoint.py`. It reaches stdout but not CloudWatch, since OpenTelemetry (OTEL) auto-instrumentation hooks only Python's `logging` module. Switch to `logger.info()`.

**Did an environment variable vanish after an update?** Compare two Makefile targets. `update-runtime-env` sends the full variable list to `update-agent-runtime`, so anything added only to `launch` disappears at the next update. Issues #5 through #13 had this root cause, with `CLAUDE_CODE_USE_BEDROCK=1` wiped repeatedly. Keep both targets in sync.